An agent's tool allow-list in `agent.yaml` can drift in the Console, so the Sentry autofix quickstart for Claude Managed Agents also limits the Sentry credential itself. Its login script, run with `npm run sentry-login`, requests fewer scopes than the Sentry MCP server advertises. If the token reports anything extra, the script says Sentry "granted more than this quickstart asked for", stores nothing, and leaves the old credential untouched. The permitted set is defined as `SCOPES` in `src/sentry-login.ts`.